Asset Turnover and Debt/Equity are the last two entries in the common ratio formulas of the comps-analysis skill, found in Anthropic's financial-services GitHub repository. The skill, which teaches Claude to build comparable company analyses as spreadsheets, defines them as follows:

```excel
Asset Turnover = Revenue / Total Assets
Debt/Equity = Total Debt / Shareholders' Equity
```

Asset Turnover has revenue on top and total assets below. Debt/Equity has total debt on top and shareholders' equity below.